**Q: I want to redo the OAuth login for a server in the MCP Inspector. I figure clearing just forgets a local token?**

It does more, which is why the web client's two **Clear OAuth** controls ask for confirmation. Clearing deletes the stored tokens and the client registration, revokes the grant unless **Revoke tokens on clear** is off, and ends a live session. The next connect runs a fresh authorization flow.

For a server with stored OAuth credentials, Clear OAuth appears as a header icon to the right of the disconnect button, and as a button on the server's card in the server list, whether connected or not. **Clear stored OAuth state** in the server's OAuth Settings also removes its tokens and client registration.